**`statistics.query` on a BigQuery job**

`statistics.query` is the object that holds query statistics on a finished BigQuery query job. The bigquery-api skill in Anthropic's claude-tag-plugins repository lists six things it carries: two byte counts, a cache indicator, slot time, a count of rows affected by DML, and `queryPlan`, which is a breakdown of the query by stage. The exact field names are these:

```
totalBytesProcessed
totalBytesBilled
cacheHit
totalSlotMs
numDmlAffectedRows
queryPlan
```